The request path of an MCP tunnel on Claude Platform (research preview) begins at Anthropic's back end, which sends the MCP request over outer mTLS to the tunnel edge, Cloudflare's edge servers. The edge carries it over the already open connection to cloudflared, the connector in your network. cloudflared passes it to the proxy, which routes it by hostname to the upstream MCP server, your private server. The response travels the same path in reverse.